**Q: "Context engineering" sounds like a fancy name for writing a better prompt. Isn't it the same thing?**

No. Anthropic's April 8, 2026 article on Carta Healthcare treats them as different work. It describes getting context right as deciding what to include, what to exclude and in what sequence. An AI agent's performance, the article says, isn't determined solely by the model; it is determined by what the model is given to work with. Even the best prompt underperforms if it is fed incomplete, unordered or poorly scoped information. Carta Healthcare's Lighthouse platform, which uses Claude to extract clinical registry data from patient records, shows the difficulty: every data point needs different source documents, a different time window and a different amount of context.